With the contents of a file or directory in hand, claude-opus-5-6 or any other model that supports the Claude API text editor tool might move on to changing something. If existing text has to give way to different text, the request holds the old and the new text, and its command is `str_replace`. If text has to be added at a particular line number, the command is `insert`. The developer's application performs either edit.